**I've been telling colleagues that with CMEK, every byte Anthropic retains for us stays encrypted under our key, no exceptions. Is that accurate?**

There is one exception to add. For organizations using a customer-managed encryption key (CMEK), content that Anthropic preserves beyond the standard retention window is re-encrypted outside your key. Anthropic does this so the investigation behind the preservation can continue independent of your key. Preservation happens only in rare cases, such as a safety review confirming severely harmful content.

The key movement is visible. Access Transparency, Anthropic's audit record on the Compliance API Activity Feed, writes a `cmek_preserve` event, and that event is your record that the re-encryption took place. Everything else that is retained stays under your customer-managed key.